**Required members in skill results sent to Claude**

Three members appear in every skill result from an MCP server: `resultType` set to `"complete"`, `ttlMs` as an integer, and `cacheScope` as either `"public"` or `"private"`. The rest depends on the request. A `skills` array holding an entry for each skill answers `skills/list`. A `skill` member with the current entry for `params.uri` answers `skills/get`, which is called on every load from a connector. A single `contents` item, with the requested `uri` plus `text` or `blob`, answers `resources/read`.